A travel itinerary service written in Java keeps one base request to Claude and occasionally needs the same request with a higher token limit for multi-week trips. The developer has been copying every field by hand into a fresh builder, afraid that reusing the first object would alter it for later callers.

The Anthropic Java SDK makes the hand-copying unnecessary. Calling `toBuilder()` on a built `MessageCreateParams` gives a builder for a modified copy, and only the differing field needs setting:

```java
MessageCreateParams params = MessageCreateParams.builder()
    .maxTokens(1024L)
    .addUserMessage("Plan a trip through Portugal")
    .model(Model.CLAUDE_OPUS_5_6)
    .build();

MessageCreateParams modified = params.toBuilder()
    .maxTokens(2048L)
    .build();
```

His worry about side effects is unfounded. Changes made on a builder never reach an object that has already been built, so `params` still holds `1024L` while `modified` holds `2048L`.